**Q: Once the timelines match up, is it enough for the report to say they're aligned?**

Not under the `root-cause-capa` skill in the Claude for Manufacturing plugin. The last of its four steps for verifying time alignment is to state the residual uncertainty, the error that may remain after the plant systems' timestamps are reconciled, and it wants that quantified. The time-alignment reference draws the contrast directly: "Aligned to within about two minutes" is a useful statement, while "Aligned" on its own is not.

The size of the error matters elsewhere in the same reference, where an illustrative example treats a clock error larger than the window being reasoned inside as making any correlation unsafe.